`default`, in the trace link for a Claude Managed Agents (beta) session, stands for the Default workspace. The full link is `https://platform.claude.com/workspaces/default/agents/sessions/{session_id}`, with the session's ID as the last segment. If the API key is not in the Default workspace, the workspace ID must take the place of `default`. With the Anthropic Rust SDK, the link can be printed right after creation:

```rust
let session = client.beta().sessions().create(params).await?;
println!("Trace: https://platform.claude.com/workspaces/default/agents/sessions/{}", session.id);
```